# Worked example: from checkpoint to regrouping in a social studies lesson

The `k12-lesson-differentiation` skill in Anthropic's k12-teacher-skills repository writes a teacher plan for a tiered social studies lesson. This example follows a lesson with a sourcing organizer and a claim paragraph, using the skill's own sample wording.

**During the lesson.** The Formative Check section must include a mid-lesson checkpoint, a specific check during sourcing or analysis work that names its trigger or artifact. The skill's sample reads: "After students complete the sourcing organizer, collect and scan: if fewer than half identified the author's purpose, pause and model the HAPP frame with a think-aloud before the claim paragraph". A plan that says only "Circulate and observe" fails.

**For early finishers.** Anchor Activity repeats the task printed on every worksheet (`from_shared: anchor_activity`) and adds one teacher-only line on when to deploy it and why it demands disciplinary reasoning.

**At the end.** The exit ticket needs sort criteria written for this lesson's standard, because generic labels do not pass. Next Steps gives each result a follow-up.

| Result | Sample criterion | Next step |
|---|---|---|
| Got it | States a claim and cites two sources with sourcing reasoning | Forward standard or upcoming lesson |
| Almost there | Claim and evidence, but sourcing reasoning missing or generic | Targeted small-group or conferring move on the specific gap |
| Needs re-teaching | Cannot state a claim independently, or cites without attribution | Specific reteach strategy, or Tier 2/3 flag if persistent |

**Regrouping.** Flexible Grouping records current tier assignments and their basis, such as a prior sourcing task or exit ticket, or "Default profile applied — no diagnostic data available". It must state explicitly that groups are revisable after the formative check. Two "Why this works" sections, each explaining one specific tier design choice, sit between Flexible Grouping and Next Steps.